**Q: Hard limit on advisor tokens in the Messages API, Python. How?**

Add `max_tokens` to the advisor tool's own definition. The advisor tool (beta header `advisor-tool-2026-03-01`) lets the executor model consult the advisor model named inside the tool, here Claude Opus 5.6:

```python
tools = [
    {
        "type": "advisor_20260301",
        "name": "advisor",
        "model": "claude-opus-5-6",
        "max_tokens": 2048,
    }
]
```

This value caps the advisor's total output for each call, counting thinking and text together. It is distinct from the request's top-level `max_tokens`, which does not bound the advisor. The option belongs to the Messages API. In Managed Agents, where you set `advisor` in the agent's `multiagent` block, there is no `max_tokens` option.